An associate has matched all her research to the boxes in her bank's slide template and is about to start adjusting fonts and alignment. Her vice president asks whether the content itself has been checked yet.

The pitch-deck skill of the Pitch Agent plugin, in Anthropic's anthropics/financial-services GitHub repository, places a step at exactly this point. Its content mapping reference, `slide-templates.md`, contains a Mapping Verification Checklist, introduced with the words "Before moving to formatting, verify mapping completeness." Mapping means assigning source data to template sections.

The checklist has four categories. Data Completeness asks, among other things, whether every placeholder has mapped data. Data Accuracy covers checks such as figures matching the original documents. Logical Consistency includes totals summing correctly. Source Attribution includes tracing every data point to a source. She works through all four categories and starts formatting afterward.